A conference producer swaps speakers in and out of Zoom webinars all week. He is scripting the work and wonders whether clearing the whole speaker lineup takes a different permission from removing one person.

It takes the same one, according to the granular-scopes reference in the Zoom plugin of Anthropic's knowledge-work-plugins repository. That file maps Zoom API endpoints to granular OAuth scopes, the permission strings listed for each endpoint. For webinar panelists it gives:

- List panelists: `webinar:read:list_panelists`
- Add panelists: `webinar:write:panelist`
- Remove a panelist: `webinar:delete:panelist`

The Remove all panelists endpoint is also listed under `webinar:delete:panelist`, so one delete scope covers both kinds of removal. Each scope also has `:admin` and `:master` variants, for example `webinar:delete:panelist:admin` and `webinar:delete:panelist:master`. His script therefore involves three scope names: one to list, one to add and one to remove.